`ALTER DATABASE ... RENAME TO` performs the database swap in a self-hosted Claude Managed Agents restore on Kubernetes. Connect to the `postgres` database as a database administrator. `<database>` is the current database and `<database>_restored` holds the loaded backup:

```sql
ALTER DATABASE <database> RENAME TO <database>_upgraded;
ALTER DATABASE <database>_restored RENAME TO <database>;
```

If a database is in use, close the connections that `pg_stat_activity` lists, such as a connection pooler's, and rerun each statement that failed.